A computer vision engineer needs a very large set of model weights for some tasks, but downloading them in her Claude Code cloud setup script makes new sessions stall. She doesn't want to drop the download, and she'd like to start asking Claude about the code while it arrives.

A SessionStart hook fits this. The setup script has roughly five minutes to build the environment cache, and big downloads often push it past that limit. She moves the largest downloads out of the setup script and into a SessionStart hook that launches them in the background. The session then becomes usable while those downloads finish.

What remains in the setup script is the lighter installation work, which she keeps trimmed so that it reliably finishes in under five minutes.